**Pasting a `/btw` answer elsewhere without losing formatting**

A Claude Code user who wants to move an answer from the `/btw` command into another place, with its formatting intact, can copy the raw markdown version to the clipboard with a single key. That key is `c`, labeled as the "c to copy" shortcut, and it was introduced in Claude Code version 2.1.163, dated June 4, 2026.